A document-summarization service has insurers, manufacturers and clinics as customers, and the clinics' uploads contain patient records. The company wants to offer Anthropic's safeguards to its customers and is tempted to click through the health-data question in the portal quickly.

That question has lasting effects for Enterprise Frontier Safeguards (EFS) on Claude Platform. An organization that processes protected health information (PHI) doesn't get EFS. Confirming in the Verification Portal that an organization doesn't process PHI rules out HIPAA readiness for that organization, and the choice is among those that are hard or impossible to reverse.

Because the clinics' traffic includes PHI, the company should plan how to split that traffic from the rest before accepting the EFS terms. PHI must not be sent to a workspace that uses EFS, including PHI sent on a customer's behalf.